Chloe has just added a database connection to her Claude Code plugin, `my-plugin`, and she is testing it by asking Claude database questions and guessing from the replies whether the connection exists. She wants a direct check.

The `/mcp` command gives her one. Her connection is an MCP server, a component that gives Claude tools from an external system, declared under the name `db` in the plugin's `.mcp.json`. She first loads the change by running `/reload-plugins` or starting a new session, then runs this in Claude Code:

```text
/mcp
```

A plugin's server doesn't appear under its bare name. The form is `plugin:<plugin>:<server>`, so the `db` server in `my-plugin` appears as `plugin:my-plugin:db`. If it is missing, `claude plugin validate` in the shell reports server entries that Claude Code would drop at load time, on Claude Code v2.1.281 or later.